**New here. Can the Robin connection for Claude answer basic office questions like when the building is open?**

It can. The Robin (Workplace) integration lets Claude look up office locations, floors, building hours and closed days, so questions about whether the office is open on a certain date or when the building closes are within its reach. It can also find people, desks or spaces by name. Two of its tools match these lookups: `graphql-mcp-server-get-building-hours` and `graphql-mcp-server-find-people`. Robin itself is the workplace platform teams use to manage desks, rooms and hybrid office schedules.